Mobile push notifications for Claude Code let Claude alert your phone while Remote Control, the link between the Claude app and a session on your computer, is active. Claude can send one when a long-running task finishes or when it needs a decision from you. You can also request one in your prompt:

```text
notify me when the tests finish
```

Two `/config` toggles cover these notifications. Push notifications can be turned on for projects as well.